Exact matching is the condition for a hit in Claude's prompt caching, the feature that reuses a stored prompt prefix. A hit requires prompt segments that are 100 percent identical, counting all text and images up to and including the block marked with `cache_control`. In practice, the cached sections must be the same across calls. With explicit breakpoints, where `cache_control` is placed on individual content blocks, the markers must also sit in the same locations each time.